# Worked example: one task moving through a Claude Agent SDK progress tracker

This trace follows a single todo through a TypeScript `TaskTracker`, a class with two maps: `pendingCreates` for creations awaiting an ID, and `tasks` for tasks keyed by ID. The session must have the Task tools. From Claude Code v2.1.268 they are default on Claude Opus 4.7, Claude Sonnet 4.6, Claude Haiku 4.5 and earlier models, and `CLAUDE_CODE_ENABLE_TODO_TOOLS=1` in `env` enables them on others.

**Step 1: creation.** An assistant message carries a `TaskCreate` `tool_use` block with the `subject` "Write stylesheet" and the `activeForm` "Writing stylesheet". The tracker saves both in `pendingCreates` under the block's `id`.

**Step 2: result.** A user message brings a `tool_result` whose `tool_use_id` equals that block `id`. The pending entry is removed. Because the result has no `is_error` and its `tool_use_result` has a `task.id`, the task enters `tasks` under that ID as `pending`. With an error or a missing ID, nothing would have been added.

**Step 3: work starts.** A `TaskUpdate` sets `status` to `in_progress`. The tracker finds the ID, applies the status and any new `activeForm`, and redraws. The summary counts completed and in-progress tasks, and picks each line's text like this:

```typescript
const text = task.status === "in_progress" && task.activeForm ? task.activeForm : task.subject;
```

The line now reads "Writing stylesheet". An in-progress task with no `activeForm` would show its `subject`.

**Step 4: completion.** After an update to `completed`, the completed count rises and the line returns to "Write stylesheet".

**Step 5: removal.** A `TaskUpdate` with `status: "deleted"` takes the task out of `tasks`. A later status update for that ID finds no entry, so the tracker ignores it.